The `secret-config.md` file of the Claude for Manufacturing plugin requires every skill that needs a commercial rate to resolve it in one order and no other:

1. The `MFG_*` environment variable, if it is set.
2. A confirmed rate in the plant's rates file.
3. A placeholder in the same place, which is priced on and labelled.
4. Nothing, in which case the skill blocks the line.